The clinical-trial-protocol-skill in anthropics/life-sciences, which generates clinical trial protocols for medical devices or drugs, begins with a choice of mode. When the skill is invoked, its implementation requirements tell Claude to display a welcome message with mode selection and then wait for the user's answer. The user picks 1 for Research Only, 2 for Full Protocol or 3 for Exit.